### Can a project file ID go to a path with `chats` in it?

**Q:** I have an ID that starts with `claude_proj_file_`. The Compliance API file path says `chats/files`, so surely a project file doesn't belong there?

**A:** It does belong there, despite the path. The file endpoints of Claude's Compliance API, `/v1/compliance/apps/chats/files/*`, accept three groups of IDs:

* the IDs listed in the `files` array
* the IDs of project files, `claude_proj_file_...` IDs included
* the `claude_file_...` IDs that appear in a chat message's `generated_files` array

The other form found in `generated_files`, `claude_gen_file_...`, is refused by these endpoints with a 400 `invalid_request_error`. Fetch the content or metadata for those through `/v1/compliance/apps/chats/generated-files/*`.